eDreams, a plugin for finding flights and hotels that is listed in the Claude marketplace, provides two tools. Their names, as the listing gives them, are:

- `search_flights`
- `search_hotels`

The pair matches the two things that the eDreams listing says the plugin helps a user search and compare in one place, namely flights and hotels.